**Can I simply execute every tool call block I find in the response and ignore the stop reason? That seems simpler.**

Check the stop reason first. In a manual loop with the Anthropic Go SDK, run tools only when `resp.StopReason` is `anthropic.StopReasonToolUse`. Any other stop can cut a tool call off, so a `ToolUseBlock` being present doesn't prove that the call is complete.

Handle `pause_turn` (a server-side tool reaching its iteration limit) before this check, since that case should re-send the history. Then leave the loop on anything else:

```go
if resp.StopReason == anthropic.StopReasonPauseTurn {
    continue // cap consecutive resumes
}
if resp.StopReason != anthropic.StopReasonToolUse {
    break
}
```

Tool execution goes below these checks, where only `tool_use` responses from the Claude Messages API arrive.